A small business owner who has built a report once needs its definition kept somewhere so it can be used again later. Anthropic's small-business plugin, found in the anthropics/knowledge-work-plugins repository on GitHub, gives that role to a file inside its report-builder skill. The list starts out empty, and the earliest entry is added only after the owner's first report has had its first run. The file that stores these previously built definitions is `reference/saved_reports.md`.